**Decision guide: can a project use the Claude Files API?**

The Files API stores uploaded files under a `file_id` so that they can be reused across Claude requests. Three questions settle whether it fits a project.

**1. Which API will read the files?**
If the answer is the Messages API, where a `file_id` goes in a `document`, `image` or `container_upload` block, both the Claude API and Microsoft Foundry (hosted on Anthropic) work, with any model. If the answer is Managed Agents, where files are mounted in a session's sandbox or referenced in a `user.message` event, the two platforms diverge. The Claude API supports files with Managed Agents on all models. Microsoft Foundry (hosted on Anthropic) lists only the Messages API for files, so a plan for that platform should be built around Messages requests.

**2. Does the project already depend on zero data retention?**
Zero data retention, abbreviated ZDR, is unavailable for the Files API. The feature's ZDR status is "not eligible," so content uploaded to it falls outside ZDR.

**3. Does the project already depend on HIPAA eligibility?**
The Files API lacks that as well. Its HIPAA status is also "not eligible."

**Reading the answers**

| Situation | Result |
| --- | --- |
| Messages API on the Claude API | Files API available |
| Managed Agents on the Claude API | Files API available |
| Messages API on Microsoft Foundry (hosted on Anthropic) | Files API available |
| Managed Agents on Microsoft Foundry (hosted on Anthropic) | Not listed as supported |
| ZDR or HIPAA eligibility is required for the file content | Files API not eligible |